Reducing the places where a vaulted key can appear starts with comparing headers and bodies. A typical service looks for its API key in a request header. A body, by contrast, is often put together from whatever content a Claude Managed Agents agent is handling, which makes it the wider surface for exposure. For an `environment_variable` vault credential whose service reads the key from a header, the narrower configuration is therefore `{"header": true}` in the `injection_location` field.